Claude in Excel was updated on February 5, 2026 alongside Claude Opus 4.6. Anthropic made it better at planning and at clarifying assumptions with users, especially as a task becomes more complex. It gained support for pivot table editing, chart modifications, conditional formatting, sorting and filtering, data validation, and finance-grade formatting. Anthropic also added two usability improvements: auto-compaction for long conversations and drag-and-drop multi-file support.